**`/goal` in Claude Code 2.1.234**

`/goal`, the Claude Code command for a session's goal, received two changes in version 2.1.234. It now clears itself with a notice, instead of staying armed, when a turn dies on an unrecoverable error such as revoked auth, an exhausted credit balance or a context overflow. And when background tasks keep a goal waiting for 30+ minutes, Claude checks in on them instead of waiting indefinitely. The opt-out for the check-in is:

```
CLAUDE_CODE_GOAL_CHECKIN_MINUTES=0
```